Most sessions of a grant-finding agent for nonprofits end after a few searches, though a few grind through dozens of funders. The developer wonders whether to shrink old history in every session or only in some.

On the Claude API, context lifecycle levers pay only when a session runs long enough to need them. Anthropic tested three on an earlier model without preserved thinking: context editing, which clears stale tool results; compaction, which summarizes history; and a prune, application code that shortened big search results. On a 20-issue triage run they saved little or nothing, and context editing raised the cost. On the long run, the prune cut cost by 39% and compaction by 32%.

The long grant searches are the candidates. On models with preserved thinking, such as Claude Opus 5.5, the prune risks a 400 error, so server-side compaction is the choice there.